**`"type": "custom"`: the client-side tool kind in Claude Managed Agents**

A tool declared with `"type": "custom"` in Claude Managed Agents is executed by your own application, never by Anthropic. The session emits `agent.custom_tool_use` with the inputs, and your code answers a permitted call with `user.custom_tool_result`. The session continues when every blocking call is resolved, although with async tools it can stay `running` in the meantime.

```json
{
  "type": "custom",
  "name": "get_weather",
  "description": "Fetch current weather for a city.",
  "input_schema": {
    "type": "object",
    "properties": {
      "city": { "type": "string", "description": "City name" }
    },
    "required": ["city"]
  }
}
```